# Ask an engineer: my C# tool runner will not compact

*Our C# agent uses the Claude SDK tool runner with Claude Opus 5.6. I call `CompactBeforeNextTurn()` to trigger on-demand compaction and cannot get a summary. Where should I look?*

On-demand compaction is a beta in which Claude returns a signed `compaction` block summarizing the history. `CompactBeforeNextTurn()` (the same name in Go, `compactBeforeNextTurn()` in TypeScript, Java and PHP, `compact_before_next_turn()` in Python) does not act immediately. The runner lets the current turn and its tool calls finish, then sends the request and adopts the returned message as its history. The request is assembled from the runner's own parameters, so inspect those.

Start with the beta. You must create the runner with `compact-2026-09-04`, because it will not be added for you. A compaction request lacking the header fails with a 400 that says `requires anthropic-beta: compact-2026-09-04`. A later request that carries the block without the header gives a less helpful validation error: `compaction` is not among the expected content block types.

Next, check `ContextManagement`. The runner excludes it from the compaction request, but a compaction edit inside it prevents the runner from compacting. Choose a single kind of compaction for that runner.

Then look at `OutputConfig.TaskBudget.Remaining`. The task budget passes through untouched, and a set `Remaining` earns a 400 on the compaction request.

Output controls should need no work from you. `StopSequences`, `OutputConfig.Format` and a `ToolChoice` of type `any` or `tool` are rejected on summarization calls, so the runner withholds them for that request and resumes sending them later. If one of them is behind your 400, move to the latest SDK version.